The watchlist skill in the Common Room plugin monitors a seller's accounts and champions for what changed in a given window. Its report opens with the three to five changes most worth acting on. The skill tells Claude to rank those changes by four criteria: recency, signal strength, fit and deal stage. The plugin is partner-built and published in anthropics/knowledge-work-plugins.